**Getting AI help without leaving Microsoft 365**

Priya runs operations for a small landscaping firm. Her day is split between spreadsheets, slide decks, proposals and email, all in Microsoft 365. Whenever she wants help from an AI assistant, she opens a browser tab, pastes in some text, and pastes the answer back.

Claude for M365 fits her routine. It is a set of Claude-powered add-ins that work inside Microsoft 365 apps, and it covers four of them: Excel, PowerPoint, Word, and Outlook. Each has its own name: Claude for Excel, Claude for PowerPoint, Claude for Word, and Claude for Outlook. Because the add-ins run within those apps, Priya can use Claude for Excel on her job-costing workbook and Claude for Word on a client proposal. For the Outlook add-in, an admin has to complete a one-time Microsoft Graph consent before it is deployed.